**What decides whether setup has to run again when I fix a tunnel's domain or ID?**

The origin of your server certificate decides it. A Claude Enterprise MCP tunnel has two deployment paths for a corrected domain or ID:

- **You supplied the server certificate:** The setup component doesn't run at all. An install made with `kubectl apply` is always in this group.
- **Setup issues the server certificate:** You remove the domain that setup stored at its first run, and you run setup again. Do this even when the domain was correct and only the tunnel ID was wrong.

For a research preview tunnel in claude.ai (its page shows a **Beta** badge or **Beta token**, or has no **Connect tokens** section), these paths apply only on release 3.0.0 or later.